Choir directors use a rehearsal planner that has Claude run code to build a seating plan file. To find that file, the Go developer wrote a regular expression that scans Claude's prose for anything resembling a filename, and it gives the app nothing to fetch.

Files written during code execution are listed in the result blocks themselves. With the Anthropic Go SDK, iterate `b.Content.Content` and take `output.FileID` from each entry, one ID per file. The same loop works for `BashCodeExecutionToolResultBlock` and for `CodeExecutionToolResultBlock`, which can appear instead when another tool lists code execution in its `AllowedCallers`.

```go
var fileIDs []string
for _, block := range response.Content {
    switch b := block.AsAny().(type) {
    case anthropic.BashCodeExecutionToolResultBlock:
        if b.Content.Type == "bash_code_execution_result" {
            for _, output := range b.Content.Content {
                fileIDs = append(fileIDs, output.FileID)
            }
        }
    case anthropic.CodeExecutionToolResultBlock:
        for _, output := range b.Content.Content {
            fileIDs = append(fileIDs, output.FileID)
        }
    }
}
```

Each collected ID can then go to `client.Files.Download`.